**Scope of the offering requirements**

Promptable and non-promptable offering requirements address companies that offer Enterprise Frontier Safeguards (EFS) with Claude to their own customers, called end customers. They cover three areas: which end customers can be served, how many user profiles are needed, and which organization serves them. Each offering's classification decides the first two, while the organization rule applies to both kinds. Zero data retention (ZDR) begins elsewhere, with checking which end customers are eligible.